**Is self-hosted Claude Managed Agents open to anyone with a Claude Console login?**

No, access has to be granted. The way to request it is to contact your Anthropic account team.

It may already be available to you, though. If you belong to a Claude Console organization that has access to self-hosted Claude Managed Agents, sign in to the Claude Console at platform.claude.com and switch to that organization. The switch is part of the procedure, so confirm which organization is active after signing in. If none of your organizations has access, the account team is the contact for requesting it.